**Q: I thought `EnterWorktree` in Claude Code branched from my local HEAD. After upgrading to 2.1.133 my unpushed commits are missing from new worktrees. Am I misremembering?**

You remember the older behavior, but it stopped being the default. Starting with Claude Code 2.1.128, `EnterWorktree` created its branch from local `HEAD`. Version 2.1.133 added the `worktree.baseRef` setting, which takes `fresh` or `head` and chooses whether new worktrees branch from `origin/<default>` or from local `HEAD`. It covers `--worktree`, `EnterWorktree` and agent-isolation worktrees.

The default is `fresh`, and that default changed `EnterWorktree`'s base back to `origin/<default>`, which doesn't contain your unpushed commits. To keep those commits in new worktrees, set:

```
worktree.baseRef: "head"
```